Nadia, a technical writer drafting docs with Claude Code, tapped `←` on an empty prompt and her conversation vanished, replaced by a list of sessions. She wants to know how to get back and what else she can do from here.

The keypress moved her session to the background and opened agent view, Claude Code's research-preview screen for background sessions. She has three options:

- Select a row and press `Enter` to open that session.
- Press `Esc` to undo the switch and return to the conversation she just left. If she sees `Still starting`, she presses `Esc` again in a moment.
- Press `Ctrl+C` twice to exit to her shell.

Since Nadia only wanted her draft back, `Esc` is the key she needs.